**At 30 or more tools, change the pattern**

Thirty is the tool count at which an MCP server should stop offering one tool per action and move to a search + execute pattern, with the option of promoting the top 3–5 to dedicated tools. Below that, a server with 15–30 tools remains workable, though its author should look for near-duplicates to merge, and 1–15 tools at one per action is the sweet spot. These thresholds are the guidance of the `mcp-server-dev` plugin's `build-mcp-server` skill, in its tool-design reference.